# Decision guide: `between_tools` or adaptive thinking for Claude Sonnet 5.5

Two thinking types come up when configuring Claude Sonnet 5.5 on the Claude API. Adaptive thinking allows the model to think before it replies. `thinking: {"type": "between_tools"}` runs it with no up-front thinking. Four questions settle which one a workload should use.

**Does the request need `xhigh` or `max` effort?** Effort is the level that governs how much the model thinks. Those two top levels reject `between_tools` with a 400 error; the setting works only up to and including `high`.

**Will effort differ from turn to turn?** Choose adaptive thinking. Once a conversation uses `between_tools`, sending a per-message `output_config.effort` (a beta feature) that departs from the active level fails with a 400 error.

**Is this a reasoning task with no tools in the request?** Choose adaptive thinking again. Without tools, `between_tools` means Claude Sonnet 5.5 replies immediately, with no thinking beforehand, and accuracy drops on problems that take several steps. The system prompt line "Think the problem through before you answer." changes nothing in that configuration.

**Is the answer JSON that has to be worked out?** Totaling figures from a document, applying a rule and ranking items are typical cases. Claude Sonnet 5.5 frequently skips thinking on them, above all at `low` and `medium` effort. Structured outputs, which constrain the response text to JSON matching a schema, leave thinking as the only place to do the working, so skipped thinking can cost accuracy. Adaptive thinking keeps that place open.

When none of these cases applies and the integration currently has thinking off, `between_tools` is the setting to switch to.